A junior developer named Tomás has been asked to route customer messages automatically, and he wants a minimal working starting point before adding anything elaborate. The `simple_classify` function in the Claude Cookbook guide "Classification with Claude", written with the Anthropic Python SDK and Claude Haiku 5.5, gives him one. It rests on three prompt engineering techniques.

First, the prompt template is structured: category definitions and the ticket arrive in clear XML that Claude can parse easily. Second, the output is controlled: the prompt requests the label between `<category>` tags, and `stop_sequences=["</category>"]` makes Claude halt right after the label. Third, sampling stays at its defaults, because current Claude models, Claude Haiku 5.5 among them, do not accept `temperature`, `top_p` or `top_k`. The constrained format is what keeps predictions consistent. Tomás can reproduce these three choices with his own categories.